**I've shipped a few MCP servers. In the mcp-builder v2 TypeScript example, `example_get_user` is the tool that shows a declared output schema, if I remember properly?**

That's right. In the SDK v2 example from Anthropic's mcp-builder skill, `example_get_user` declares `outputSchema: UserSchema`, where `UserSchema` is the Zod schema for a user. It wraps the ID in `encodeURIComponent` in the request path, and it returns the parsed user twice, as `structuredContent` and as `JSON.stringify` text.

```typescript
const raw = await apiRequest<unknown>(`users/${encodeURIComponent(user_id)}`, {}, ctx.mcpReq.signal);
const user = UserSchema.parse(raw);
return {
  content: [{ type: "text", text: JSON.stringify(user, null, 2) }],
  structuredContent: user
};
```

This tool and `example_search_users` carry identical annotations: `readOnlyHint: true`, `destructiveHint: false`, `idempotentHint: true` and `openWorldHint: true`.